**Q: My understanding was that the Sendcloud plugin for Claude can only look up contracts, not change them. Correct?**

No, it also has tools that change them. The Claude marketplace listing for the Sendcloud shipping plugin shows six contract tools, and three of those create, update or delete a contract:

- `contracts_scp_post_create_contract` creates a contract.
- `contracts_scp_patch_contract` updates one.
- `contracts_scp_delete_contract` deletes one.

The other three retrieve information:

- `contracts_scp_get_all_contracts` lists contracts.
- `contracts_scp_get_specific_contract` fetches a particular contract.
- `contracts_scp_get_all_contracts_schemas` gets the contract schemas.

According to the listing, access through Claude follows the user's existing Sendcloud permissions.